Building a slide of Claude add-on usage by team, a business analyst at an insurer finds that the team figures add up to more than the company total. He suspects a bug in his script.

The script may be fine. When results from `GET /v1/organizations/analytics/plugins`, the Get Plugin Usage endpoint in the Claude API's beta organization analytics, are grouped with `group_by[]=rbac_group_id`, a user is attributed to every RBAC group they held at any point during each covered UTC day. Someone in two groups, or someone who switched groups during a day, counts under both. The grouped rows are therefore not an exclusive partition and can sum above organization-level totals. For the company figure, he should run the request without grouping instead of adding the group rows together.